# Worked example: a troubleshooting article for an import error

Suppose customers hit a "Connection refused" error when importing data. The `/kb-article` skill in the customer-support plugin of Anthropic's knowledge-work-plugins repository would treat this as a troubleshooting article, the type meant to diagnose and resolve a specific problem. Filled in with a title, its template looks like this:

```
# Error: 'Connection refused' when importing data

## Symptoms
- [What the user observes]

## Cause
[Why this happens — brief, non-jargon explanation]

## Solution
### Option 1: [Primary fix]
[Steps]

### Option 2: [Alternative if Option 1 doesn't work]
[Steps]

## Prevention
[How to avoid this in the future]

## Still Having Issues?
[How to get help]
```

The title describes what the user sees and carries the exact error message, since customers copy and paste error text into search. Throughout the body, the writer keeps to customer language over internal terminology, on the pattern of "can't log in" instead of "authentication failure".

Symptoms come ahead of Cause because customers search for what they see. If the root cause of the import failure is complex, the explanation given to customers stays simple. The skill asks for multiple solutions when possible, so the most likely fix becomes Option 1. The closing section points the reader to support.

A last pass covers keywords. The writer adds common synonyms, which the skill illustrates with "delete/remove", "dashboard/home page" and "export/download". Alternate phrasings go into the overview so that the issue is addressed from different angles, and the category and tags are chosen to match how customers think about the product.